# Annotated listing: two toolsets, two policies

One agent in Claude Managed Agents (beta) can hold the agent toolset and an MCP toolset side by side in its `tools` array. An MCP toolset exposes the tools of an MCP server to the agent. This Python SDK call gives each entry its own permission policy, the setting that controls whether a call runs, waits or is evaluated by the server.

```python
agent = client.beta.agents.create(
    name="Repo Assistant",
    model="claude-opus-5-6",
    mcp_servers=[
        {"type": "url", "name": "github", "url": "https://mcp.example.com/github"},  # A
    ],
    tools=[
        {
            "type": "agent_toolset_20260401",
            "default_config": {"permission_policy": {"type": "always_ask"}},  # B
        },
        {
            "type": "mcp_toolset",
            "mcp_server_name": "github",  # C
            "default_config": {"permission_policy": {"type": "always_allow"}},  # D
        },
    ],
)
```

**A.** The server is declared in `mcp_servers` with a type, a name and a URL.

**B.** A policy is written as an object with a `type` field. Placed in this entry's `default_config.permission_policy`, it makes every tool of the agent toolset wait for approval.

**C.** The value of `mcp_server_name` must match the `name` of a server in `mcp_servers`. Both are `github` here.

**D.** `always_allow` runs the GitHub server's tools without any check. It covers the tools that the server offers today and also those that the server adds later, so it belongs only on a server that you trust.

Deleting line D changes the behavior. In the API, an MCP toolset defaults to `always_ask`, so each GitHub call would wait for your approval. On Amazon Bedrock, an MCP toolset sent with no policy gets `auto`, or `always_ask` where `auto` isn't available.